**Microsoft Foundry: no `fallbacks` field**

Microsoft Foundry is a platform where server-side fallback, the beta that has the API retry a refused Claude request on another model, isn't offered. A request there that includes `fallbacks` fails with a 400 `invalid_request_error`. The beta is available on the Claude API and on Claude Models on Google Cloud (Anthropic managed). Foundry developers have two alternatives: use client-side fallback, or write their own retry.